Four threads finish early and the next phase still starts late: the timeline appears to point at a culprit, yet the delay may come from a condition written into the plan that no timestamp reveals. Dependencies of that kind live in the dynamic workflow, the plan a Claude Managed Agents (beta) agent writes for a workflow run. Event timings record only when phases and threads ran. To learn what they were waiting on, a developer has to ask the agent for the workflow, which is a paid turn.